**Decision guide: which Zoom Rooms call changes a location or a room's tags?**

The Zoom Rooms API has several endpoints that act on a single location or on tag assignments. This guide follows `rooms.md`, the Zoom Rooms reference in the Zoom plugin's rest-api skill (anthropics/knowledge-work-plugins). Prefix each path with `https://api.zoom.us/v2`; the identifiers in parentheses are operation IDs.

*If the location's profile is the target,* use `/rooms/locations/{locationId}`. Read it with `GET` (`getZRLocationProfile`) or update it with `PATCH` (`updateZRLocationProfile`).

*If the location should be removed,* send `DELETE` to that same path (`deleteAZRLocation`).

*If the location's settings are the target,* add `/settings`. `GET /rooms/locations/{locationId}/settings` (`getZRLocationSettings`) reads them, and `PATCH /rooms/locations/{locationId}/settings` (`updateZRLocationSettings`) updates them.

*If the location belongs under another parent,* add `/location` and switch to `PUT`. The call `PUT /rooms/locations/{locationId}/location` (`changeParentLocation`) changes the assigned parent location.

*If tags should go onto Zoom Rooms identified by their location,* add `/tags`. `PATCH /rooms/locations/{locationId}/tags` (`AssignTagsToZoomRoomsByLocationID`) assigns tags to Zoom Rooms by location ID.

*If only one room is involved,* use the room path. `PATCH /rooms/{roomId}/tags` (`AssignTagsToAZoomRoom`) assigns tags to that Zoom Room, and `DELETE /rooms/{roomId}/tags` (`unassignZoomRoomTag`) un-assigns tags from it.

Scope names vary by operation and are often granular, so check the Zoom API Hub page for the chosen call before implementation.